The email address, user ID, IP address, and user agent of the person behind a Claude event are found in `email_address`, `user_id`, `ip_address`, and `user_agent`. These sit inside an `actor` object whose own `type` is `user_actor`. Next to `actor`, the event lists `id`, `created_at`, `organization_id`, `organization_uuid`, and a top-level `type` naming what happened. An event whose `type` is `claude_chat_created`, for example, can also show `claude_chat_id` and `claude_project_id`. The Compliance API calls such an event an `Activity` record.